Every item in a secondhand musical-instrument shop has a brand, and guitars also have a string count. The Java developer wants to define the brand once, but isn't sure whether reusing the class will put it at the top level of Claude's JSON or inside a sub-object.

With structured outputs in the Claude Java SDK, where the schema is derived from your classes, the reuse pattern decides that:

```java
static class Instrument {
    public String brand;
}

static class Guitar extends Instrument {
    public int strings;
}

static class GuitarListing {
    public Instrument instrument;
    public int strings;
}
```

Inheritance is flat. `Guitar` places base and derived properties side by side:

```json
{ "brand": "Acme", "strings": 6 }
```

Composition nests. `GuitarListing` holds a field of another class type, which becomes its own object:

```json
{ "instrument": { "brand": "Acme" }, "strings": 6 }
```

Pick `extends` when the consumer reads top-level keys, and a class-typed field when it expects grouped data.